After a long shift, a nurse named Tomás has no patience for menus. He keeps copying the same entries between two productivity apps, repeats a few chores every week, and has smart devices at home that each come with their own controls. He asks whether he could just type what he wants in ordinary words.

The IFTTT listing in the Claude marketplace describes that approach. It says users can use simple natural language, directly from the chat, to have Claude handle repetitive tasks, sync data between productivity apps, and control smart home devices, and it presents this as a way to save time. Tomás first adds IFTTT to Claude from claude.com/marketplace/plugins/ifttt, then writes his requests in the chat as plain sentences.